**Choosing the schedule interval for the On-Call Kit's weather report**

The schedule interval of the weather report routine in the On-Call Kit (anthropics/oncall-kit) should be the tightest cadence that the team ever wants. The cadence guard inside the weather skill, not the schedule, decides whether a given firing does anything. `templates/routines.md` attaches a warning: "Never set the schedule slower than the fastest target gap, or a page-severity incident can't get its tight cadence." A target gap is the spacing the guard aims for, and it is shorter while such an incident is open.